**Q: I'm presenting our new AI policy at the all-staff meeting next week, and honestly I'm nervous. Claude helped us write it. My plan was to open with the list of banned uses so nobody misses them. Good idea?**

Flip the order. For a nonprofit rolling out a policy drafted with Claude, Claude Academy's "Generate an AI policy" use case recommends opening with what staff can do with AI tools. Donor communications, grant research and administrative tasks are the examples it gives. Cover the restrictions after that. Nothing gets dropped, since the prohibited uses are still presented, only later in the meeting. Starting with approved uses shows staff that the policy exists to enable responsible use, not merely to limit their behavior. If the written document leads with restrictions too, Claude can help you reorder its sections.